`JoinParam` is the structure that the C++ example in the Zoom plugin's Linux Meeting SDK bot guide passes to `Join()` on an `IMeetingService`. Its `userType` is set to `SDK_UT_WITHOUT_LOGIN`, and its `JoinParam4WithoutLogin` part receives the meeting number, display name and password. The OBF ("on behalf of") token goes in `app_privilege_token`.

```cpp
JoinParam joinParam;
joinParam.userType = SDK_UT_WITHOUT_LOGIN;
JoinParam4WithoutLogin& param = joinParam.param.withoutloginuserJoin;
param.meetingNumber = meetingNumber;
param.userName = botDisplayName.c_str();
param.psw = password.c_str();
param.app_privilege_token = obfToken.c_str();
SDKError err = meetingService->Join(joinParam);
```